**Q: Isn't web fetch still experimental outside Anthropic's own API?**

No. Claude's web fetch tool, which retrieves content from specified webpages and PDF documents, has stable status on four platforms: the Claude API, Claude Platform on AWS, Claude Models on Google Cloud (Anthropic managed) and Microsoft Foundry.

Two details narrow that list. On Microsoft Foundry, deployments hosted on Azure get only the basic version, `web_fetch_20250910`, without dynamic filtering, response inclusion or cache bypass, while deployments hosted on Anthropic support all versions. The model matters too: with Claude Mythos Preview, web fetch is available on the Claude API and Microsoft Foundry.